The Fulfil connector in the Claude marketplace lets Claude work from records held in Fulfil, an ERP for e-commerce brands, to answer questions about inventory, orders and purchasing. Its listing gives one example for each area. For inventory: "How many units of SKU-1042 are on hand in each warehouse, and how many are already allocated?" For orders: "Why hasn't order SO-8891 shipped?" For purchasing: "Which purchase orders are past their expected delivery date?"